**Would a fresh Admin API key clear `cmek_key_disabled`?**

*The Plugins API keeps answering "key disabled", so I was about to ask for a replacement API key. Display names are also coming back null. Claude Enterprise.*

The key in that error is a different one. `cmek_key_disabled` and `cmek_key_network_blocked` refer to your organization's customer-managed encryption key, which encrypts plugin version files and five version fields. They do not refer to the Enterprise Admin API key that authenticates your requests.

The fix is to restore the encryption key. Doing so clears every effect of the outage: the `400` errors on uploads, archive downloads, and served-version changes, the refused deletes in the library marketplace, and the `null` values in `display_name`, `description`, `manifest_version`, `release_notes`, and `components`.